Devon runs a marketing agency's site-audit agent. After finishing one client's site, he wants the next job to allow a different list of domains, and he is looking for a setter on the browser object he already has.

The options of the Anthropic TypeScript SDK's beta browser toolset (`browser_toolset_20260801`) are `configs`, `urlPolicy`, `filePolicy`, `confirm` and `toolConfigs`. To change any of them, he builds a new toolset and a new runner:

```ts
const browser = new MyBrowser(backend, { urlPolicy: examplePolicy(['iana.org']) });
const runner = new Anthropic().beta.messages.toolRunner({
  model: 'claude-sonnet-5-6',
  max_tokens: 1024,
  tools: [browser],
  messages: [{ role: 'user', content: 'Open iana.org and tell me the page heading.' }],
});
```

`MyBrowser` is his driver class and `examplePolicy` is his own URL check. The runner never closes a browser, so he calls `await browser.close()` on each toolset when he is done with it.